Lumonic, the Claude marketplace plugin for analyzing portfolio data and reporting in Claude, includes two resource tools and two skill tools in its tool list:

```
resources_list
resources_read
skills_list
skills_read
```

Each pair follows the same naming pattern, with one tool ending in `_list` and the other ending in `_read`. Claude's access through the plugin is limited to the Lumonic workspaces and data available to the authenticated user.